**Q: I assumed the Claude Tag API was generally available to anyone with a Claude account. Can my small team script which plugins Claude loads in Slack?**

Only if your organization is on Claude Enterprise. The Claude Tag API is restricted to Claude Enterprise organizations, and that restriction covers managing the plugins of a Bundle, the object that supplies Claude with tools in Slack channels and workspaces. It isn't generally available either: the API has beta status, and its beta header is `experimental-claude-tag-2026-10-21`. In the Python SDK, the Bundle plugin methods sit under the beta namespace, at `client.beta.organization.claude_tag.bundles.plugins`.